Synthesize-research, the user research skill in Anthropic's product-management plugin, warns against demographic personas, which are defined by age, gender or location instead of behavior. Its stated reason is that "Behavior predicts product needs better than demographics." The skill also lists having too many personas as a common mistake. It calls 3-5 personas the sweet spot and says that more than that are not actionable.